Beatriz, a technical writer, edits her team's hookify rules and finds regular expressions hard to read. She asks whether a condition can simply look for a plain word, or check how a path ends.

It can. The writing-hookify-rules skill for the hookify plugin, in Anthropic's claude-plugins-official repository, lists six values for a condition's `operator`, the setting that decides how matching works. `regex_match` does regex pattern matching. `contains` checks for a substring, and `not_contains` requires that the substring is not present. `equals` needs an exact match. `starts_with` checks a prefix and `ends_with` checks a suffix.

Only the first of these involves regex. To look for a plain string, Beatriz can write:

```yaml
  - field: new_text
    operator: contains
    pattern: API_KEY
```